**I'm a product manager, not a finance person. Is the ChartMogul MCP server still meant for someone like me, and what would I use it for?**

Product teams are one of its stated audiences. The ChartMogul listing in the Claude marketplace says the MCP server is built for founders and for go-to-market, product and finance teams. It also names five uses: investigating business performance, identifying growth opportunities, uncovering churn drivers, exploring customer relationships and answering complex questions about a SaaS (software-as-a-service) business. Those uses are the listing's own description, and it doesn't assign them to particular teams.